A Claude Code plugin is assembled from components, which include skills, agents, hooks and MCP servers. Three things describe each component. It has a default folder inside the plugin, such as `skills/` for skills or `agents/` for subagents. It has an optional key in the manifest, `.claude-plugin/plugin.json`, that replaces that folder or adds to it. It also has a name that the user sees once the plugin loads, such as `/my-plugin:review` for a skill called `review` in a plugin called `my-plugin`.